An engineering manager wants a simple inventory that pairs each credential's ID with a name that people can read. The `anthropic_beta_vault_credentials` data source in the Anthropic Terraform provider (public beta) returns a vault's credentials in a read-only list called `items`. Each item has `id`, the credential's unique ID in the form `vcrd_...`, and `display_name`, a human-readable name. It also carries `vault_id` (the vault that it belongs to), `metadata` (a Map of String with arbitrary key-value pairs), `auth` (the authentication configuration), and `created_at` and `updated_at`, both RFC 3339 timestamps. The last attribute, `archived_at`, is null if the credential is not archived.

```hcl
variable "vault_id" {
  type = string
}

data "anthropic_beta_vault_credentials" "all" {
  vault_id = var.vault_id
}

output "inventory" {
  value = {
    for c in data.anthropic_beta_vault_credentials.all.items :
    c.id => c.display_name
  }
}
```